**`task_type` `"mcp_task"` in SDK sessions**

`"mcp_task"` is the `task_type` of an MCP (Model Context Protocol) task running in the background of a Claude Agent SDK for TypeScript session. Version 0.3.319 added this MCP task support. Background running has two requirements: the session uses streaming input, and this variable is set:

```
CLAUDE_AUTO_BACKGROUND_TASKS=1
```

The support is not available on Bedrock, Vertex or Foundry.